**How do I know the change took effect?**

An on-call engineer has just changed the network restrictions on her team's Claude Code self-hosted runners. Her usual test is to try a couple of addresses by hand from a runner and see whether they fail.

Those restrictions are the runner egress rule, which limits what runners can reach when they use the self-hosted Agent Proxy (public beta). It is an nftables rule on a Linux VM and a NetworkPolicy on Kubernetes. The egress check script is the test made for it, and the rule works when each line of the script's output prints `PASS`.

She runs the script at three moments: after applying the rule, after reopening direct access to the Anthropic API, and after closing that access again. A result with any line that doesn't print `PASS` doesn't confirm the rule.